**How to verify the ERP connection in tres-invoice-bill-matching**

Step 1 of the tres-invoice-bill-matching skill, in the TRES Finance plugin for Claude Code, confirms that an ERP (enterprise resource planning system) is connected before any invoice or bill is matched to a ledger transaction.

**1. List the integrations** with this GraphQL query:

```graphql
query { integration(first: 50) { results { id integratedApp isErp connectionStatus companyName } } }
```

**2. Filter the results.** Keep rows where `isErp == true` and `connectionStatus == "ACTIVE"`. Skip any row whose `integratedApp` is empty, as the API occasionally returns a null row.

**3. Recognize the app.** `XERO` stands for Xero, `QUICKBOOKS` for QuickBooks Online and `NETSUITE` for NetSuite. Should an unknown value turn up, `introspect("IntegrationsQueryNode")` confirms the enum, which is the list of allowed values.

**4. Act on the number of connected ERPs.**
- None: tell the user to connect one at https://app.tres.finance/settings/integrations, then stop.
- One: use it without asking, and name the company and app with "Matching against {companyName} ({integratedApp})."
- Several: ask the user to choose, since different ERPs have separate invoice and bill stores.

**5. Cache the choice.** Keep the chosen ERP's `id`, `integratedApp` and `companyName` for later steps. This check runs only once per session. The skill is a loop, and after a successful match it asks "Match another?" and resumes at Step 2, where the user's input is identified, without repeating the ERP check.